**Q: I figured a consulting firm like Bain only gave Claude to its tech specialists. Did ordinary staff get it too?**

They did. Bain & Company rolled out Claude to all 19,000 of its employees, as part of the firm's suite of AI platforms and tools. The deployment covers both client work and internal operations. That firm-wide rollout is also the foundation of the partnership that Bain and Anthropic announced on August 25, 2026: the partnership builds on it, and Bain's own deployment serves as a reference point for how the firm advises clients on their enterprise rollouts.